**Making a pull request requirement binding for Claude in Slack**

Three kinds of requirement call for enforcement when Claude Tag opens pull requests: a mandatory label, a check that has to pass, and sign-off from a person other than the one who requested the change. A memory note or a skill is the wrong home for these, and a `CLAUDE.md` file only guides Claude's work. What actually gates the pull request is a repository rule, such as a required status check.